**Q: My plan is to install a Claude Code plugin, leave it off, look through its files, and then enable it. Will that work?**

Usually not, because installing a Claude Code plugin also enables it. The exception is a plugin whose manifest or marketplace entry has this setting:

```
defaultEnabled: false
```

Such a plugin stays disabled after installation, provided you haven't enabled it yourself. For any other plugin, installing and enabling happen together, and an enabled plugin's MCP and language servers are ones Claude Code connects to or starts. Do the review first: read the plugin's files in its repository before you install it, since an installed plugin can execute arbitrary code with your user privileges.